For an offer letter and an offer-call deck to cite a company's actual terms, Claude Cowork has to be able to read them. Collect the offer letter template, candidate summary, comp approval, and benefits one-pager in a single local location such as `Hiring / Senior-PM-Growth / offers`, and grant access through the Claude desktop app. Claude saves its email draft, filled offer, and HTML deck next to those inputs. This location is called the working folder.